**Sandbox code and credentials in Claude Managed Agents**

Code in the Claude Managed Agents (beta) sandbox can use a credential, and that is a security risk with two typical forms. A script that the agent was tricked into running may send the agent's key to an outside host, or it may use the key to read every customer's orders. The matching controls are credentials in vaults, limited networking, and approvals for risky actions. Vault secrets are kept outside the sandbox.